**Q: We've run our compliance program in Vanta for a while. If I install the Vanta plugin for Claude, Vanta is still the system of record and Claude just coordinates the work around it, correct?**

Correct, according to the plugin's listing in the Claude plugin marketplace. The listing says Vanta remains your source of truth, and it describes Claude's role as an orchestrator for your security and compliance workflows. In practice, the Vanta plugin lets you ask Claude about your compliance status, find out which tests need attention, and draft infrastructure fixes without leaving where you work. A question like "What's my SOC 2 completion status?" goes to Claude in plain language, and Claude reaches Vanta's security and compliance platform through the Vanta MCP server.